The inputs of a Claude Managed Agents (beta) session can change after the session starts. A developer may create the session with `data.csv` mounted, later attach a second uploaded file, check which resources are now present, and finally detach one that has served its purpose. In the Anthropic Go SDK those three steps correspond to `Add`, `List` and `Delete`, all found under `client.Beta.Sessions.Resources`.